**Is there an undo for attaching a customer-managed key in Claude?**

*If CMEK doesn't suit us after a month, I assume we detach the key and carry on as before.*

There's no detach step. With customer-managed encryption keys (CMEK), where Anthropic encrypts certain data at rest using a key in your AWS KMS, Google Cloud KMS, or Azure Key Vault, an attached key can't be removed and can't be replaced with a different one.

You can still rotate the key, audit its use, and remove Anthropic's access. Disabling or deleting it doesn't work as an undo: within about an hour of disabling, Anthropic can no longer decrypt the protected data, and after deletion Anthropic can't recover it.